A compute administrator has installed a stack of protein design programs on a GPU machine and wants proof that each one runs before a scientist spends an hour on design. Step 2 of Route A (Claude Code on a GPU machine the user controls) in Anthropic's Binder Gauntlet skill covers this. It takes 10 to 20 minutes the first time, mostly spent correcting `TOOLS.md`, the file saying how to call each tool.

He creates a working folder outside the repository, adds `TOOLS.md`, `target/` and `controls/`, starts Claude Code there and pastes:

```
Before we start, check my setup. Confirm this folder holds target/ (with README.md, construct.fasta
and at least one structure file), controls/ and a filled-in TOOLS.md, and list anything missing.
Then run nvidia-smi and the smoke test TOOLS.md gives for each tool, one at a time. Show me a short
table of the GPU and each tool (OK, or failed with the first error line), then stop.
```

The guide says not to continue until every tool in `TOOLS.md` has responded on this machine.